According to the athletedata listing in the Claude marketplace, a user of the plugin can ask Claude for a single session or a full training plan. Claude then builds structured workouts in the user's own zones and sends them straight to a Garmin, COROS, Suunto or Apple Watch, where they are ready to start with one tap.